**Getting terminal Claude Code and desktop Cowork under a BAA**

Turning on HIPAA for a Claude Enterprise plan does not, by itself, extend the Business Associate Agreement (BAA) to Claude Code or Cowork. Another action is required from the Primary Owner, and at present it is open only to organizations with an Anthropic account team. It targets Claude Code running in the terminal or in Claude Desktop's Code tab, and Cowork running in Claude Desktop. These are the products' local modes, and the extra step is applying the HIPAA configuration to Claude Code (local mode) and Cowork (local mode).